Tool composition in programmatic tool calling is ordinary Python control flow. On the Claude API, supported models such as Claude Opus 5.6 see your tools as callable Python functions, a form that draws on Claude's training on large amounts of code. A chained call feeds one function's output into the next, a loop repeats a tool over many items, and a conditional picks a branch. These constructs stand in for what would otherwise be a series of model round trips.